`response.content` and `tool_use_id` are the two things a manual agentic loop on the Claude Messages API must carry forward. For every turn on which the loop continues, append the full `response.content` to the messages, which preserves the `tool_use` blocks holding Claude's tool calls. In Python:

```python
messages.append({"role": "assistant", "content": response.content})
```

Each `tool_result` that you send afterwards has to include the `tool_use_id` matching the call it answers.